A newly hired quality coordinator must draft a corrective-action report this week, and she cannot find the company's official form for it.

The report in question is the 8D, an eight-discipline problem-solving document, drafted at step 6 of the `inspection-to-capa` chain in the Claude for Manufacturing plugin. If the plant's 8D template is unavailable, the skill tells Claude to use the standard eight-discipline structure and to flag that the controlled template was unavailable.

She still gets a draft, marked so that reviewers know it is not on the plant's controlled form. The content rules for step 6 describe what it holds: D1 to D5 and D7 are populated from the evidence, while D6 and D8 stay as structured placeholders because they need a real-world outcome and a human signature.